# Questions from a Console admin preparing Okta SSO for Claude

**Which role lets me set this up?**
In a Console organization, single sign-on (SSO) setup with Okta takes the Admin role, and the organization needs a parent organization. On Claude Team and Enterprise plans, the required role is Owner or Primary Owner. Okta administrator access is needed in every case.

**Does my domain need any preparation?**
Yes. It has to be verified in Claude's Identity and access settings before the Okta work starts.

**Where do I find the values that Okta asks for?**
The WorkOS setup flow, which you start from the Identity and access settings, provides the ACS URL, the Entity ID, and the SCIM credentials. Console organizations open platform.claude.com/settings/identity, while Team and Enterprise plans use claude.ai/admin-settings/identity. Keep the flow open beside the Okta Admin console as you work.

**What is the first action in Okta?**
Go to **Applications → Applications → Create App Integration**. Two SSO methods are possible, "SAML 2.0" and "OIDC," and SAML 2.0 is the recommended one. Name the app "Claude" and click "Next."

**How can I tell that the finished setup works?**
Have a test user complete SSO and check that they land in your organization's workspace. If you enabled SCIM provisioning, which has Okta create assigned people in Claude and is limited to Enterprise plans and eligible Console organizations, also look at the provisioning logs to confirm that people were successfully created in Claude.

**What should I send if I need help?**
Give the Claude Support team two things: your organization's domain and a screenshot of your Okta SAML configuration.